Work-product protection is generally tied to litigation, and its scope varies by jurisdiction. For legal work done with Claude that isn't litigation-related, Anthropic says the focus would be on two other things: attorney-client privilege, where it applies, and Anthropic's contractual no-training and confidentiality commitments. Neither of these depends on litigation. Anthropic gives this as its perspective as of June 2026 and not as legal advice.